**Seeing which commits Claude Code made, from OpenTelemetry**

To see in telemetry the SHA and branch of commits that Claude Code created through its Bash or PowerShell tool, run v2.1.269 or later with `OTEL_LOG_TOOL_DETAILS=1`. After a `git commit` succeeds, the `claude_code.tool_result` event for that call carries the SHA as `vcs.ref.head.revision`. The branch arrives as `vcs.ref.head.name`, and `vcs.ref.head.type` has the value `branch`. A commit on a detached HEAD leaves out those last two attributes, so a query for such commits should rely on the revision.